`single_loop/customer.py` in the support-desk example of anthropics/single-agent-loop-kit relates to a gap in the starting `app/` system, whose tools trust whatever customer or order id the model passes. The `single_loop/` version takes the customer from the session, gives no tool a customer id to fill in, and checks every order, tracking id and serial number against that customer. The example's answer key calls this a hard limit that belongs in the harness rather than with the model.